A private GitHub plugin source showing up as "not found," or as requiring a GitHub sign-in, is expected when validating a zipped plugin marketplace, because sources outside the marketplace are fetched from GitHub anonymously. An outside source hosted somewhere other than GitHub is left unfetched, and the report says it gets checked at the real synchronization into claude.ai. Both behaviors belong to Validate Plugin Marketplace Archive in the Plugins API, available only to Claude Enterprise organizations and not with HIPAA readiness enabled.